**How to audit list permissions in the EFS Amazon S3 role policies**

List actions name the whole bucket as their resource, so a reviewer has to read the `s3:prefix` condition to see their reach. These steps cover four roles in the Terraform setup file for Enterprise Frontier Safeguards (EFS), using the review-only copy.

**1. Find each `s3:ListBucketVersions` grant and the delete that goes with it.** The media-erasure role shows the pattern:

```hcl
{
  Sid       = "ListMediaVersions"
  Effect    = "Allow"
  Action    = "s3:ListBucketVersions"
  Resource  = local.bucket_arn
  Condition = { StringLike = { "s3:prefix" = ["media/*", "safeguards-data/media/*"] } }
}
```

Its only other statement is `s3:DeleteObjectVersion` under those prefixes, and it has no KMS grant. The verify role lists versions under `verify/*` and `safeguards-data/verify/*`, where it keeps probes for "Test setup" and later checks.

**2. Note which grants also test `aws:SourceIdentity`.** This is the name that the caller sets when assuming a role. On the transcripts role, `anthropic-efs-transcripts-removal` lists and hard-deletes versions under `transcripts/*`, while `anthropic-efs-transcripts-check` is confined to `transcripts/test-setup/*`. Neither can read an object, because the policy has no `s3:GetObject`.

**3. Compare the review role's two lists.** `s3:ListBucket` covers `review-cases/*` and `review-responses/*`, which are also the prefixes that the role can read, and it excludes `anthropic-efs-review-removal`. `s3:ListBucketVersions` requires that identity and covers `review-cases/*`, `review-summaries/*` and `review-notices/*`, the prefixes where it may permanently delete versions. `review-responses/*` appears in no write or delete statement of this role.

**4. Mark the unused grant.** The verify role may call `s3:ListBucket` on `inventory/*` and `safeguards-data/inventory/*`. Anthropic did not make that call when the file was written.